The message prefix `'claude-opus-5-6' does not support tool types:` marks a 400 error on the Claude API, and the message names the tool type that Claude Opus 5.6 rejected. Earlier computer use versions, `computer_20251124` and `computer_20250124` among them, produce it. The fix is to declare the `computer_toolset_20260801` toolset instead. This change affects code that comes from Claude Opus 5, Opus 4.8, Opus 4.7, Opus 4.6, Opus 4.5, Opus 4.1 or Claude Sonnet 5.